Halfway through adding a reusable instruction template to her Python MCP server, a student named Amara gets stuck. An example she was following uses `base.Message` and `base.UserMessage`, and nothing in her file defines `base`.

She is writing an MCP prompt, a function that returns a list of messages for clients to send to Claude, and the base message types for prompts have to be imported first. The import line is:

```python
from mcp.server.fastmcp.prompts import base
```

With that at the top of the file, `base.Message` serves in the return annotation, as in `-> list[base.Message]`, and `base.UserMessage` wraps her text as a user message:

```python
return [
    base.UserMessage(prompt)
]
```

Here `prompt` is the string of instructions that her function builds.